The handoff report template of the `oncall-handoff` skill (claude-tag-oncall plugin, anthropics/claude-tag-plugins) places two limits on what a report repeats. Restricted incident channels are linked rather than quoted. The weekly digest, the template's compact variant for a broad audience that fits on one screen and is grouped by service, carries no customer names and no names of individuals.